Latency and cost targets are cases where editing the prompt may be the harder route. Picture a Claude-based chat assistant whose answers meet the team's quality criteria but miss its speed target and its spending target. The team could keep revising the prompt, yet an easier improvement is sometimes available elsewhere. That other option, which Anthropic names for both latency and cost, is choosing a different model.